# Worked example: a first agent session in the self-hosted Claude Managed Agents console

Priya is signed in to the console, the browser interface of her team's self-hosted Claude Managed Agents server. She wants an agent to run a shell command, and she writes no code to get there.

She selects **Agents** in the sidebar and clicks **Create agent**. As the starting point she picks **Blank agent**, types a name, and clicks **Create agent** again, which opens the agent's page.

Next she clicks **Start session**, and the console asks for an environment. The choice matters: a blank agent's built-in tools, `bash` among them, are executed by a worker, so she needs an environment that a worker is polling. Had she picked one without a worker, the first tool call would have waited until a worker ran it. Environments are created by administrators, who can look at an environment's **Workers** tab to see its workers, so Priya asks an administrator which one to use. She selects it and clicks **Create session**.

The session's page opens. Priya types her request into the box at the bottom and sends it, and the page updates while the agent works.

Partway through, a tool call waits for her decision. Its card offers two buttons, **Approve** and **Deny**, and the session's badge reads **Idle** during the wait. She clicks **Approve**.

Later she wants to open a different session that she created. She selects **Sessions** in the sidebar and then the session. The same route opens sessions that an application started through the API, when her role lets her see them.